More than 700 actions in GoHighLevel, spanning contacts, conversations, calendars, deals, invoices, emails, social posts, AI agents and other areas, come with a plugin whose name mentions only workflows. That figure is the claim of the Claude marketplace listing for Workflow Builder for GoHighLevel, which says users receive all MakeBox tools for GoHighLevel. The connector included with the plugin is named Makebox Ghl, and the address it connects to is mcp.makebox.ai.